Whether Claude users can email an artifact invitation to someone outside their organization depends on plan and configuration. Team organizations start with the ability enabled, and Enterprise organizations start with it disabled. It is unavailable to some organizations, among them those with a hybrid deployment, zero data retention with redaction, education or K-12 terms, CMEK (customer-managed encryption keys), or a HIPAA-ready configuration. The setting behind these defaults is named Email invitations outside your organization.